**The `<routine-fire-payload>` block**

`<routine-fire-payload>` is the wrapper that surrounds the `text` value sent to the `/fire` endpoint of a Claude Code cloud scheduled task (formerly a routine, in research preview). The block labels the text as untrusted data and tells Claude not to follow instructions inside it unless the task's own prompt says to. Because of this wrapper, the value never reaches the task as a bare message. Text supplied with **Run now** in the web UI is wrapped in the same way.